An event planning agent compares venues, caterers and dates before replying. To cover the wait, its developer rotates made-up captions such as "Crunching options…" that have nothing to do with the actual work.

The Claude Messages API can supply real status text through the thinking display setting, which controls what `thinking_delta` events contain. Two values suit this, and both are in beta:

- `"titles"` sends short thinking titles that say what Claude is working on, with at most one title in each delta.
- `"updates"` sends only the progress updates that some models write between tool calls.

For a single caption line, `"titles"` fits: the app swaps in each new title as it arrives. `"updates"` depends on the model writing such updates, and under it a block of reasoning still streams at least one empty `thinking_delta`, which the caption code should skip.